A program manager needs a comparison of design options by Friday, but the analysts have not finished evaluating them. She asks whether a report is still possible. Under the variant manifest contract of the claude-for-manufacturing plugin (GitHub repository anthropics/claude-plugins-official), it is, with the limits stated. The manifest has one row per design variant and an optional `analysis_results` field, filled once an analysis tool or a person has evaluated the variant, since `design-space-explore` does not run simulation.

If `analysis_results` is absent on every row, the `trade-study-report` skill scores on judgment and marks the study judgment-based. If results are present on only some rows, the skill scores what is analyzed, reports the gap per option and never imputes a score for the options still waiting.